Some setup answers take more than a tap. A privacy policy, data processing agreement (DPA) template, reference privacy impact assessment, DPA negotiating positions or systems list for data subject access requests must be typed or uploaded, unlike controller vs. processor or regulatory footprint. In those cases Claude is instructed to announce that it will wait and to hold the next question until a reply arrives. Users supplying a seed document may paste it, give a file path or URL, or say "skip for now" and have the gap flagged in their practice profile. The cold-start-interview skill of privacy-legal (anthropics/claude-for-legal) sets these rules.